An organization on a Team or Enterprise plan may want Claude Desktop to offer only the desktop extensions (packaged local MCP servers) that its members need. Its Owners and Primary Owners can switch public extensions on or off, use an allowlist to pick the specific extensions that members reach, and upload custom extensions for one-click install. Together these are the admin controls for desktop extensions. They work inside the app, so any enterprise policy control set at the user-machine level takes precedence over them.